Finance analyst Aisha wants HubSpot deals that closed within a date range, have an owner assigned and carry a certain word in the name. She needs the right comparison for each condition.

The hubspot-api reference in Anthropic's claude-tag-plugins repository lists the filter operators for HubSpot CRM search (`POST /crm/v3/objects/{type}/search`): `EQ`, `NEQ`, `LT`, `LTE`, `GT`, `GTE`, `BETWEEN`, `IN`, `NOT_IN`, `HAS_PROPERTY`, `NOT_HAS_PROPERTY`, `CONTAINS_TOKEN` and `NOT_CONTAINS_TOKEN`.

For the range on `closedate`, Aisha uses `BETWEEN`, which takes `value` plus `highValue`; date values are ISO-8601 or epoch milliseconds. `HAS_PROPERTY` on `hubspot_owner_id` handles the owner. `CONTAINS_TOKEN` on `dealname` matches whole words, and `*` works as a prefix or suffix wildcard, as in `renew*`. Matching against a list uses `IN` or `NOT_IN` with `values: [...]`, which must be lowercase for string properties.